`set_reminder` is the Python tool function that creates reminders in Claude Academy's "Claude with Amazon Bedrock" course. The implementation that comes with the course has a limit: it only prints output. It could be extended to integrate with an actual reminder system, but as provided it has no such connection. The project's routing function, `run_tool`, invokes it when Claude requests the tool by name:

```python
    elif tool_name == "set_reminder":
        return set_reminder(**tool_input)
```